An Admin API key (`sk-ant-admin...`) is the wrong credential for registering end customers as user profiles on the Claude API. The caller, whether a service account or a person, needs at least the developer role. From such an identity, two credentials open the `/v1/user_profiles` endpoints: a token scoped `workspace:developer`, or a Developer API key.